**Q: A colleague mentioned an Anthropic demo that writes a resume for you. I assume I upload my old CV and it reformats it?**

It starts from a name instead. The Resume Generator demo in the `anthropics/claude-agent-sdk-demos` repository web-searches a person's name, drawing on LinkedIn, GitHub and news, and assembles the findings into a resume. The output is a one-page `.docx` file.

The Resume Generator is one of several applications in that repository showing what can be built with the Claude Agent SDK, and it has its own directory with setup instructions. As with the other demos there, it's meant for local development only and should not be deployed to production or used at scale.